Projection scenarios in a data pack, such as the Management Case and Base Case, must be backed by five kinds of documentation. These are the key assumptions for each scenario (revenue growth, margins, capex %), the reason for every adjustment, sensitivity analysis on key variables, historical forecast accuracy where it is available, and a comparison with industry benchmarks. Together they form the assumptions schedule called for in Phase 4 of datapack-builder, an investment-banking plugin skill in anthropics/financial-services.